**Q: Three quick ones on Claude Managed Agents vaults: can I read a credential back, how does it get tied to the right MCP server, and do I need a refresh job?**

**Reading back:** no. Vault credentials in Claude Managed Agents are write-only, so you can store a secret with `vaults.credentials.create()` but you can't retrieve its value afterward.

**Matching:** MCP credentials are matched to MCP servers by URL. The URL on the credential has to correspond to the URL of the server that the agent declares, which makes it the first thing to compare when a server isn't getting its credential.

**Refreshing:** MCP credentials refresh automatically, so you don't need to write your own refresh job for them.